A sports trivia generator built on the Messages API limits how many lookups it makes, turns on references for its material, and marks its web tools for caching. While porting it to Claude Managed Agents (beta, header `managed-agents-2026-04-01`), the developer looks for where to copy those three options.

They have no place on the agent toolset. `max_uses`, `citations`, and `cache_control` are not available for the web tools on the Managed Agents toolset, which is one of its differences from the Messages API server tools. The port should leave them out.

The `web_search` and `web_fetch` entries do accept `enabled` and `permission_policy`, plus either `allowed_domains` or `blocked_domains` to control reachable hosts. `web_fetch` also takes `max_content_tokens`, a positive integer that caps the fetched page content included in the context, and `web_search` takes `user_location` to localize results. The trivia generator's configuration is rebuilt from those settings.